With time for only one upgrade this sprint, Marco, a solo developer, must decide how to improve the plain chunk-and-embed search behind his Claude-powered code Q&A tool.

Contextual Embeddings is the place to start. The technique adds relevant context to each chunk before it is embedded, so a fragment no longer lacks the surrounding information that explains it. In the Claude Cookbook guide "Enhancing RAG with contextual retrieval" (September 13, 2024), it produced the largest single improvement of the techniques tried, which the guide put at about 5-7 percentage points. Scores use Pass@k, whether the correct chunk is among the first k retrieved, on a dataset of 9 codebases:

| Approach | Pass@5 | Pass@10 | Pass@20 |
|---|---|---|---|
| Baseline RAG | 80.92% | 87.15% | 90.06% |
| Contextual embeddings | 88.12% | 92.34% | 94.29% |

Marco would generate context for each chunk at ingestion, using prompt caching, and embed the enriched chunks.